Claude Opus 4.6 improved by over 23 percentage points on Claude Sonnet 4.5 in the Real-World Finance evaluation, Anthropic reported on February 5, 2026. Real-World Finance is Anthropic's internal measure of Claude's performance on about 50 investment and financial analysis use cases. Anthropic described Claude Sonnet 4.5, the baseline in this comparison, as its state-of-the-art model just a few months earlier.